**Q: I'm a quality engineer. Which clauses does the `supplier-quote-request` skill attach, and what happens when two customer programs have different clauses on one part?**

In Step 4, this skill from Anthropic's Claude for Manufacturing plugin attaches the quality clause list at its current revision. The list covers certifications, material certs, first article inspection, PPAP submission level, certificate of conformance, right of access, change notification, retention and lot traceability. The skill holds that "Revision matters as much here as on the drawing."

Where clauses vary by customer program on the same part, Claude is told to surface the variation and never to merge the sets. The skill directs Claude to its `reference/quality-clauses.md` file for this step.